**Detecting a reply that missed the JSON schema**

On models later than Claude 5.5, a reply might not follow the JSON schema that an app sent in `output_config` for Claude API structured outputs. The JSON from such a reply should not go straight into the app's logic. One more attempt is reasonable, and the alternative is to hand the request to a person. An app can catch the situation by checking `stop_reason` in the response, which then reads `schema_enforcement_failed`.